**Design note: proposals to read before building an MCP server over HTTP**

Our team plans a Model Context Protocol (MCP) server and wants a reading list of Specification Enhancement Proposals (SEPs), the numbered proposals for major MCP changes. Everything listed is Final, meaning finalized with a complete reference implementation, and Standards Track unless marked otherwise. Creation dates are in parentheses.

**State and request flow**
- SEP-2575, "Make MCP Stateless" (2025-06-18)
- SEP-2567, "Sessionless MCP via Explicit State Handles" (2026-03-11)
- SEP-2322, "Multi Round-Trip Requests" (2026-02-03)
- SEP-2260, "Require Server requests to be associated with a Client request" (2026-02-16)
- SEP-2549, "TTL for List Results" (2026-04-09), where TTL means time to live

**Transport and tracing**
- SEP-2243 standardizes HTTP headers for the Streamable HTTP transport (2026-02-04).
- SEP-1699 supports SSE (server-sent events) polling via server-side disconnect (2025-10-22).
- SEP-414 documents OpenTelemetry trace context propagation conventions (2025-04-25).

**Errors**
- SEP-1303 treats input validation errors as tool execution errors (2025-08-05).
- SEP-2164 standardizes the resource-not-found error code (2026-01-28).

**Deprecation**

Before the design depends on roots, sampling or logging, we read SEP-2577, "Deprecate Roots, Sampling, and Logging" (2026-04-14). The older SEP-1577, "Sampling With Tools" (2025-09-30), also has the status Final, so we read the two together. The policy side is SEP-2596, "Specification Feature Lifecycle and Deprecation Policy" (2026-04-17), which is a Process SEP.